"Write tool descriptions and error messages" is a part of the Claude Academy course "Build an MCP server". It holds two lessons. The first is "Write descriptions for your MCP tools", and the second is "Write error messages for your MCP tools". In the course outline, this part comes after the lesson on adding an MCP server to Claude Code and before the part called "Choose what to expose".